**Q: I cloned anthropics/launch-your-agent and found a file called interview.md among the skill's references. What's it for?**

That file describes how the launch-your-agent skill turns a short, iterative interview with a technical founder into a concrete, launchable configuration for Claude Managed Agents (CMA). launch-your-agent is a Claude Code skill that interviews a founder about what they want to build, scopes a first version and launches it in their own account. The file lives at `.claude/skills/launch-your-agent/references/interview.md`. It is a companion to `cma-primitives.md`, and the two divide the work: `cma-primitives.md` is the inventory of what can be configured, while interview.md explains how a founder's answers become choices among those configurable pieces.